Cost and usage reports in the Claude Enterprise Analytics API typically reflect activity within 4 hours of the underlying usage, though the delay might reach 24 hours. This schedule is separate from the daily snapshots of the engagement and adoption endpoints. Reported values can change after they first appear, and there is no fixed date after which a month's values are final.